One phone costs nothing, while a second phone or a mode of the user's own requires paying once. That is the pricing given in the Claude marketplace listing for Tinyphone, a plugin that limits the apps on a kid's or a parent's iPhone. The single payment buys Tinyphone Pro, which covers both the additional phones and the user's own modes.